Two engineers at a travel startup disagree about a prompt they send to Claude. Mateo is sure his draft is clear and effective. Ingrid thinks it needs rewording. Neither has anything to point to except taste, and the argument has lasted a week.

Whether a drafted prompt is effective is not known until someone evaluates it objectively. A prompt evaluation workflow supplies that measurement. The pair would merge a set of sample inputs into the prompt, send each completed prompt to Claude, have a grader score the responses, and average the scores. Running Mateo's wording and Ingrid's wording through the same process gives each version a number. This systematic approach removes the guesswork from prompt improvement, because the team changes the prompt on the basis of measured results instead of opinion.